**How to review a payroll-prep run sheet before approving it**

These steps are for an owner using the payroll-prep skill in Anthropic's Small Business plugin. The skill's run sheet is designed around two checks made in a fixed order: whether anyone's line looks wrong, then whether the business can afford the total. Content that serves neither check is left off as clutter that would make the skim less careful.

1. **Go through the people.** Each person has one block with regular, overtime and PTO lines and gross pay. Look inside the block for flags, such as a clock-in with no clock-out. The format attaches them to the person because a separate list at the bottom gets skipped.

2. **Read the cash line.** If cash data is available, it shows the account balance, what the run takes and on which date. The skill's sample begins, "Account balance is USD 31,400. This run takes USD 10,652 on the 20th." It goes on to mention another queued payment run and what would be left. If cash data is missing, the line says there is no current balance and gives the amount needed in the account by the pay date.

3. **Answer the approval question.** It comes last on the sheet and is put as a total and a date:

> 5 people, 230 hours, USD 10,652 out on March 20, with 2 flags still open. Stage it?

4. **Reconsider any open flags.** Flags open at this point are ones you chose to leave. Claude is instructed to say the count regardless, because this is your final chance to change your mind before the sheet becomes a paycheck.